An organization that keeps its code on a self-managed GitHub Enterprise Server (GHES) instance can share internal Claude Code tooling from that same instance. The repository is laid out exactly as it would be on github.com. Administrators do need to consider where it gets added, since each surface (CLI and desktop, managed settings, claude.ai, cloud sessions) installs it differently and uses different credentials. This arrangement is a GHES-hosted plugin marketplace, part of the GHES support on Team and Enterprise plans.